# Questions administrators ask after turning on label blocking

These answers concern the `sensitivityLabels` list on Claude Desktop's local Microsoft 365 connector, which blocks files (from version 2.37337.1) and email (from version 5.1231.0) that carry listed Microsoft Purview sensitivity labels.

**A user uploaded a labeled spreadsheet and Claude read it. Is the list broken?**
No. Uploaded files, folders on the device, and other connectors are separate routes to Claude, and the list doesn't block them.

**Does the list follow the user into Claude for Excel?**
It doesn't. Claude for Excel, PowerPoint, Word, and Outlook are outside what this list blocks.

**Claude copied a folder that held labeled files. Why was that allowed?**
The connector doesn't check the files inside a folder when Claude moves, copies, or deletes that folder.

**Text from a blocked email showed up through a forward. How?**
Quoting a blocked email doesn't make a forward or reply blocked. The new message is blocked only when it has a listed label itself.

**The connector's log shows no label for a file that should have one. What next?**
Verify that sensitivity labels are enabled for SharePoint and OneDrive files; see https://learn.microsoft.com/en-us/purview/sensitivity-labels-sharepoint-onedrive-files. The labels observed for a file appear as `observedLabelIds` in the `read_sensitivity_labels_observed` line of `mcp-server-office365-builtin.log`, in Claude Desktop's logs directory.

**An item with none of our listed labels was refused. Why?**
That happens when the connector can't read the label. The same log names the cause in the `code` of a `mail_blocked_by_sensitivity_label` line for email, or a `read_blocked_by_sensitivity_label` line for files.